**A genealogy app's filter lets only one kind of block through**

Family historians chat with Claude about conflicting census records, and the app's backend sorts each response by block type. It recognizes ordinary thinking blocks and discards anything else related to reasoning. A reviewer asks whether that list is complete.

It isn't. A Claude API response can include redacted thinking blocks as well as thinking blocks, so the backend needs to recognize both. Claude Platform documents four aspects of these blocks: their summaries, their signatures, how they stream, and how to send them back. The developer should add a case for redacted thinking blocks and go through those four aspects in the Thinking blocks reference. Because the app's conversations continue over several requests, the rules for sending blocks back should be read before deciding that any block can be dropped.